`{"type": "auto"}`, used as a `permission_policy` in Claude Managed Agents, leaves the judgment on each tool call to the server. It is not a human checkpoint. Once the server determines that a call is safe, the call runs before any person has seen it, and what it did may not be reversible. For a tool whose calls a person must review first, override the policy with `always_ask`, as this toolset does for `bash`:

```json
{
  "type": "agent_toolset_20260401",
  "default_config": { "permission_policy": { "type": "auto" } },
  "configs": [
    { "name": "bash", "permission_policy": { "type": "always_ask" } }
  ]
}
```